**`/plugins` does not cover all skill use**

`GET /v1/organizations/analytics/plugins`, the Claude API's beta Get Plugin Usage endpoint, leaves out skill use that was recorded without any plugin. Such use is in none of its rows. The `third-party` bucket does not pick it up either, because that bucket is for plugins whose name was not provided. Outside sessions run by the Claude desktop app, the omitted use can include skills enabled on a member's account. To track skill use, call the analytics `/skills` endpoint.